Extract, verify, restart: that is the Helm sequence for putting an MCP tunnel in Claude Enterprise onto the certificate authority (CA) that setup added. The stored CA is written to `ca.crt`, overwriting a file of that name where you run it. The stored server certificate is then piped to `openssl verify` (OpenSSL 3), and `deployment/mcp-tunnel` restarts only when verification passes. Without `OK`, stop and revoke nothing. Substitute your own install name for `mcp-tunnel` if it differs. A research preview tunnel must run release 3.0.0 or newer.

```bash
kubectl -n mcp-tunnel get secret mcp-tunnel -o jsonpath='{.data.ca\.crt}' | base64 -d > ca.crt
kubectl -n mcp-tunnel get secret mcp-tunnel -o jsonpath='{.data.tls\.crt}' | base64 -d |
  openssl verify -no-CApath -no-CAstore -CAfile ca.crt &&
  kubectl -n mcp-tunnel rollout restart deployment/mcp-tunnel &&
  kubectl -n mcp-tunnel rollout status deployment/mcp-tunnel
```